**Q: I've run proxies for years, so give me the edge cases. Can a secret from the self-hosted Agent Proxy's secrets file ever end up at Anthropic?**

Yes, in three cases. With Claude Code's self-hosted Agent Proxy, a secret from the secrets file (a YAML file on the proxy's machine), or a Google Cloud ID token the proxy creates, isn't sent to Anthropic except when:

1. The entry's `allowed_hosts` includes an Anthropic host.
2. A service repeats it in a response to the session.
3. A call that uses the proxy's cloud identity returns it to the session.

The last two count because what the session reads can reach Anthropic, such as in its transcript.